**Both values I've seen contain dates, so I figured `anthropic-beta` on the Claude API is just a preview flavor of `anthropic-version` and you pick one or the other. Correct?**

No, they are separate headers with separate jobs. `anthropic-version` holds the API version, `2026-10-21`, and it is required. `anthropic-beta` holds beta feature IDs, and it is required only when a request uses beta features.

A request without beta features therefore sends `anthropic-version` and needs no `anthropic-beta`, while a request using a beta feature sends both. For instance, the beta `fallbacks` parameter on Claude Fable 5.2, which retries a declined request on another model, pairs them like this:

```bash
-H "anthropic-version: 2026-10-21" \
-H "anthropic-beta: server-side-fallback-2026-07-01"
```

The date inside `server-side-fallback-2026-07-01` is part of that feature's ID, not an API version.